**One-time and recurring prompt cache rewrites**

A mid-conversation system message, a top-level effort change, and 25 tokens appended to the system prompt each cost at most one prompt cache rewrite on the Claude Messages API. In Anthropic's October 2026 test of a 101,000-token conversation, the request after each of these changes read the new cached prefix. A new status line at the front of the system prompt behaved differently and wrote everything again. The models were Claude Fable 5.1, Claude Opus 5.5, Claude Sonnet 5.5 and Claude Haiku 5.5.